**`memories.delete()` doesn't touch versions**

`client.beta.memory_stores.memories.delete()` in the Python SDK deletes a memory from a Claude Managed Agents memory store (beta). With `mem` as the memory and `store` as its store, the call is:

```python
client.beta.memory_stores.memories.delete(
    mem.id,
    memory_store_id=store.id,
)
```

The memory's versions, the immutable `memver_...` snapshots created by each mutation, belong to the store and stay behind. Content that the memory once held therefore remains in history after this call. Scrubbing sensitive content from those versions is a separate operation named redact.